Imagine a shop's recommendation feature in which Claude responds with product IDs and the shop's code looks each one up, so shoppers get the shop's own data. Adding an open text field to the schema would not be a limit. The Claude Platform feature behind this pattern is structured outputs, and using it this way is an output guardrail for a non-promptable offering, one that depends on product-enforced limits.